`settings.reply_mode` describes how Claude takes part in a Slack channel set up for Claude Tag. Its options, as read by the `anthropic_beta_claude_tag_slack_channel` data source in the Anthropic Terraform provider (public beta), are `always_awake`, `automatic`, `mention_only` and `thread`. Only a channel stores a reply mode, and no settings level passes one on, so it is always null on a workspace.

```hcl
output "reply_mode" {
  value = data.anthropic_beta_claude_tag_slack_channel.example.settings.reply_mode
}
```